A consulting firm's admin wants consultants to have two days instead of one before Claude Desktop forces a restart, and wants configuration edits noticed sooner. So far she has been emailing people to relaunch.

Her bootstrap server, the HTTPS endpoint that returns each user's configuration, can control both timings. `relaunchEnforcementHours` sets how long users can keep working after a change that needs a restart (24 hours by default, in Claude Desktop 1.40609.0 and later). `configRecheckIntervalMinutes` sets how often running apps check for a new response (10 minutes by default). In the flat response format she adds:

```json
{
  "relaunchEnforcementHours": 48,
  "configRecheckIntervalMinutes": 5
}
```

If some laptops ignore the new values, she should look at their profiles. When a device's profile sets only app-behavior keys, the app can take these two keys from the profile alone and disregard the response's values.